A subtitling studio wants to size every film script before translation, but its accountant refuses to pay for a second Claude call per script just to take a measurement. No such charge exists. The Claude API's token counting endpoint, `messages/count_tokens`, takes the same structured inputs as a message request and reports the total input tokens without cost.

The constraint is speed. Calls are capped by a requests-per-minute (RPM) rate limit set by the usage tier: 5,000 on Start, 10,000 on Build and 20,000 on Scale. If the studio's backlog ever demands more than its tier allows, it can request a higher limit. The returned figure is an estimate, so the input tokens used by the real translation request may differ by a small amount.